**Q: I'm writing an exhaustive handler for Claude beta responses in C#. What block kinds can show up?**

`BetaContentBlock`, the union type for blocks in `BetaMessage.Content` in the Anthropic C# SDK, has 18 variants. Each has a method named `TryPick` plus the variant name, such as `TryPickToolUse` or `TryPickCompaction`:

1. `Text`
2. `Thinking`
3. `RedactedThinking`
4. `ToolUse`
5. `ServerToolUse`
6. `WebSearchToolResult`
7. `WebFetchToolResult`
8. `AdvisorToolResult`
9. `CodeExecutionToolResult`
10. `BashCodeExecutionToolResult`
11. `TextEditorCodeExecutionToolResult`
12. `ToolSearchToolResult`
13. `McpToolUse`
14. `McpToolResult`
15. `McpToolListing`
16. `ContainerUpload`
17. `Compaction`
18. `Fallback`

The list applies to responses from `client.Beta.Messages.*`, whose types are in `Anthropic.Models.Beta.Messages`.